Devon is a freelance copy editor who was added to a publisher's Claude Team plan for a six-month contract. The contract is over, and he wants his account taken out of the publisher's organization. His role there is ordinary member, not Owner.

On a Claude Team or Enterprise plan, a member who isn't an Owner needs to contact one of the organization's Owners to have their account removed. Devon's next step is a message to an Owner at the publisher asking for the removal. He should know that being removed does not delete his account or data. Permanent deletion is a further step that an Owner or Primary Owner requests from Anthropic Support, and it can't be undone.